# Code review: a shell script that publishes a Plugin

This script calls Create Plugin in the Claude Plugins API, which is open only to Claude Enterprise organizations without HIPAA readiness enabled. `$API_BASE` stands for the API host, and the credential is omitted from the listing.

```bash
curl --retry 5 -X POST "$API_BASE/v1/organizations/plugins" \
  -H 'anthropic-beta: ce-plugins-2026-09-01' \
  -F 'files=@review-pr.zip' > plugin.out

if [ "$(jq -r '.content_scan.reason' plugin.out)" != "null" ]; then
  echo "Scan flagged the plugin"
fi
```

**The part name is wrong.** The endpoint reads file parts named `files[]` and does not read one named plain `files`. Change the line to `-F 'files[]=@review-pr.zip'`.

**Remove the automatic retry.** A 503 with `error_code` `registration_pending` means that the Plugin and its version were already stored, with their IDs in `details`, though they are not yet usable in claude.ai. Repeating the create returns `plugin_name_taken`. The script should create a version on the stored Plugin, which completes it.

**Check `status` before `reason`.** A non-null `reason` is a finding only on a `warn` or `fail`. When `status` is `errored`, it explains the missing verdict. An invalid archive needs changed files and a new version, an unfinished scan calls for a retry in claude.ai if offered, and an unavailable scan calls for reading the version again later before any retry. A null `reason` is not proof of a pass either: on an errored scan it means that a compliance configuration ruled the scan out.

**Mind the credential and the quota.** The script needs an Admin API key with the `write:plugins` scope. If it runs in a loop, pace it: the organization has 60 requests per minute across all Plugins API calls that create, change, or delete something.